Testing the "service paused" screen of a knitting-pattern explainer is awkward: nobody wants to spend a whole month's allowance on the Claude API just to see the failure. A stubbed response does the job, provided it matches the HTTP 429 body that the Claude API returns once an organization reaches its tier's monthly spend cap:

```json
{
  "type": "error",
  "error": {
    "type": "rate_limit_error",
    "message": "You have reached your API usage limits: your organization has crossed its monthly API usage threshold, set based on your organization's API tier. You will regain access on 2026-09-01 at 00:00 UTC.",
    "details": { "error_code": "enforced_spend_limit_reached" }
  },
  "request_id": "req_018EeWyXxfu5pfWkrYcMdjWG"
}
```

The message says that the organization crossed the monthly threshold set by its API tier, and it names when access returns; the date above is an example. The stub should send status 429 with no `retry-after` header. On the Messages API, `error.details.error_code` is what distinguishes this response from a rate limit, which has the same error type.